**Reading and changing an organization's compliance settings in TypeScript**

An organization's compliance settings sit at one fixed path, `/v1/organizations/compliance_settings`, with no ID in it. A GET request returns them and a POST request modifies them, and the response type is `BetaComplianceSettings` whichever request is sent. Code written with the Anthropic TypeScript SDK makes these requests through two beta methods that skip the ID argument: `client.beta.organization.complianceSettings.retrieve` to read and `client.beta.organization.complianceSettings.update` to write.

```ts
// read -> BetaComplianceSettings
client.beta.organization.complianceSettings.retrieve({ ...params })
// write -> BetaComplianceSettings
client.beta.organization.complianceSettings.update({ ...params })
```